# Briefing: questions before adding the Voiceflow plugin to Claude

This briefing answers four practical questions about the Voiceflow plugin, using the descriptions in its Claude plugin marketplace listing.

**Which addresses does the plugin connect to?**
There are two, one for each of its connectors. The address mcp.voiceflow.com is reached by the connector called "Voiceflow". The address www.voiceflow.com is reached by the connector called "Voiceflow Knowledge".

**What skills come with it?**
Six skills are listed, each a named component for a kind of task. One is called simply voiceflow. The other five are voiceflow-build, voiceflow-debug, voiceflow-environments, voiceflow-evaluations and voiceflow-functions.

**What does the plugin say about merging and publishing?**
Those actions fall under voiceflow-environments, whose description reads: "Resolve Voiceflow environment aliases and drafts, clone environments, compare changes, and merge or publish only after the user confirms each action." The skill therefore directs Claude to wait for the user's confirmation before a merge or a publish, and the confirmation applies action by action.

**What is available when an agent misbehaves?**
The voiceflow-debug skill exists to diagnose broken Voiceflow behavior. It works from three kinds of evidence: configuration, traces and transcripts. The listing names four situations that call for it, which are wrong routing, failed tools, empty values and unexpected answers.